Samir sends Claude each customer message with the instruction "pick a category" and a bare list of names. Neighbouring categories keep getting mixed up, and he isn't sure what else belongs in the request.

A fuller prompt template is the answer given in the Claude Cookbook guide "Classification with Claude" (May 19, 2024). A prompt template defines the structure and format of the prompts used for classification, and the guide's version combines three things. The first is the user query, meaning the text to classify. The second is the class definitions, which describe what each category covers. The third is a set of relevant examples from a vector database, a store of training-data embeddings searched by similarity. Samir already sends the query, so he needs to replace his bare names with definitions and add retrieved examples.